Before letting an AI near his finances, the owner of a six-person cleaning company has a blunt question: will it pay his staff or send in paperwork without him?

With Claude for small business, Anthropic's set of ready-to-run workflows for owners, the line is drawn explicitly. Claude drafts and prepares the work. Payroll is set up for the owner to submit, so the final step of paying his crew is his own action. Claude also doesn't file anything on his behalf.

He controls two further settings. He chooses which tools Claude connects to, and he chooses how often Claude asks for approval. Claude shows its plan before it acts, and the permissions that he has already set in each tool still apply. In Anthropic's words to owners, "You make the calls and sign off."